Fatima administers her company's list of approved software dependencies. A C# team has submitted two requests, one for Anthropic's AWS library and one for its Bedrock library, and she is about to merge them as duplicates under a single entry.

Merging would be a mistake, because the Anthropic C# SDK has two separate packages here. `Anthropic.Aws` is the AWS provider, and `Anthropic.Bedrock` is the Bedrock provider. Both are found in the anthropics/anthropic-sdk-csharp workspace, a repository containing several packages, and each is listed under its own name.

Fatima therefore records `Anthropic.Aws` as one entry and `Anthropic.Bedrock` as another, and asks the team which of them its project references. Her review material is separate too: every package in the workspace maintains its own changelog, so the release notes and version history for `Anthropic.Aws` are in that package's changelog, not in the Bedrock provider's.